**Q: I'm a Claude Tag admin. I can see a "Retention policy" row with a number of days in our Claude Tag settings, but its Edit button does nothing for me. Is it broken?**

Most likely your role lacks the **Privacy** permission. The **Retention policy** row in **Organization settings > Claude Tag** shows Owners and Claude Tag admins the saved period after which inactive Claude Tag sessions are deleted, an Enterprise plan setting. Its **Edit** button links to the **Retention period for Claude Tag sessions** row in **Data and privacy**, where the value is set.

For a Claude Tag admin, that button works only if the role also includes **Privacy**. With **Can view**, it opens the saved period. With **Can manage**, you can change it.